A podcast hosting company keeps copies of the records showing when Anthropic accessed its data, and its platform engineer wants mathematical evidence that a given record was committed and is unchanged. Claude Platform's Access Transparency transparency log (beta, for eligible customers, read through the Compliance API) supplies that. It is a Merkle tree in which each event is a leaf.

The engineer starts from the event exactly as the Activity Feed serves it and builds a leaf entry: one schema-version byte, then the UTF-8 bytes of RFC 8785 (JSON Canonicalization Scheme) JSON holding that version's fields. Hashing follows RFC 6962, which puts a different prefix on leaves than on interior nodes. In Python:

```python
import hashlib

def leaf_hash(version: int, canonical_json: str) -> bytes:
    entry = bytes([version]) + canonical_json.encode("utf-8")
    return hashlib.sha256(b"\x00" + entry).digest()

def node_hash(left: bytes, right: bytes) -> bytes:
    return hashlib.sha256(b"\x01" + left + right).digest()
```

The `0x00` prefix belongs to the hash input and comes before the version byte.